A meetup organizer who uses a powered wheelchair hopes to bring a stack of flyers, some balloons and a small speaker to Anthropic's conference to promote her group. Under the Code with Claude Code of Conduct, her wheelchair is allowed: accessibility mobility devices are permitted, although bicycles, skateboards, skates and motorized recreational devices are prohibited. The promotional kit has to stay home. Signs, banners, flags, handouts or materials intended for demonstration or distribution are prohibited items, as are inflatable items such as balloons or beach balls, and megaphones, portable speakers, horns, whistles or other noise-making devices. The list also bans adhesives, including glue or bonding agents; handcuffs, zip ties, chains or other restraint-type items; drones or unmanned aircraft; and clothing or items displaying offensive language or images.